**For a Zoom App session cookie I'd keep SameSite on something restrictive, like I do for ordinary web apps. That works inside the Zoom client too, right?**

Not according to the Hello World Zoom App quick start in the partner-built Zoom plugin for Claude (anthropics/knowledge-work-plugins). It states that SameSite=None is required for Zoom's embedded browser. Its Express server configures the cookie-session middleware this way:

```javascript
// Cookie session - SameSite=None required for Zoom embedded browser
app.use(cookieSession({
  name: 'session',
  keys: [process.env.SESSION_SECRET],
  maxAge: 24 * 60 * 60 * 1000,
  sameSite: 'none',
  secure: true
}));
```

Three settings stand out: `sameSite: 'none'`, `secure: true`, and a `maxAge` of 24 hours expressed in milliseconds. The example's OAuth flow depends on this session, which stores the code verifier, the state value and, later, the tokens.